Henrik supports technicians who repair industrial pumps. He has hundreds of manuals and wants Claude to answer questions from them. His current method is to guess which manual is relevant and paste pages in by hand, and he wants the relevant passages found automatically.

Retrieval Augmented Generation (RAG) is the topic he needs, and the Claude Academy course "Claude with Google Cloud's Vertex AI" devotes its fifth module to it. The "Retrieval Augmented Generation" module starts with an introduction, then text chunking strategies and text embeddings. It presents the full RAG flow and follows with a lesson on implementing that flow.

The remaining lessons are BM25 lexical search, a multi-index RAG pipeline, reranking results and contextual retrieval. Henrik can begin with the chunking lesson for the question of how to split his manuals, and check his understanding with the module's quiz.